`CLAUDE_CODE_DISABLE_WEB_FETCH` turns off the WebFetch tool in Claude Code when its value is `1`. Only WebFetch is affected: the separate WebSearch tool remains available in the session. The variable needs Claude Code v2.1.285 or later. In a macOS, Linux or WSL shell, set it ahead of the launch command:

```bash
export CLAUDE_CODE_DISABLE_WEB_FETCH=1
claude
```